**Identity provider integration for workload authorization grants**

Identity provider integration lets an organization use its identity provider to control which agents get access through workload authorization grants, the Claude Managed Agents feature in which an agent calls an MCP server under its own identity. The integration is in beta. To receive integration details, name your provider when you request access at https://claude.com/form/workload-authorization-grants.